Memorized training data is not the only thing a language model such as Claude can draw on. Passing it material retrieved from an external knowledge base at query time improves factual accuracy and ties the answer to evidence. This helps especially when citations must be explicit, information must be current, or knowledge is specific to a domain. How well it works hinges on how good and how relevant the knowledge base and the retrieved material are. The technique is retrieval augmented generation (RAG).